When a financial spreadsheet produces wrong output, for instance because the balance sheet fails to balance, a formula has broken, or cash fails to tie, the finding is graded Critical. That grade comes from the severity scale of audit-xls, a skill in the earnings-reviewer agent plugin of Anthropic's GitHub repository anthropics/financial-services, whose other two grades are Warning and Info.